A customer's OAuth access token from Claude Platform Linked billing (beta) works on a short list of Claude API endpoints: `/v1/messages`, `/v1/chat/completions`, `/v1/messages/count_tokens` and the Models endpoints. Requests to any other endpoint go out as your operator service account. So do all requests that you pay for yourself, which includes those that use billable code execution, since these can't bill a customer.